A software team that wants to localize its app, documentation and files without leaving a chat with Claude can add a connector from the Claude marketplace that links Claude to the team's translation projects. Through it, Claude handles those projects in the conversation itself. The connector belongs to General Translation, an AI localization platform whose intended users are software teams.